In a tax-preparation walkthrough, users answer a question, go hunting for a form and come back ten or forty minutes later. The developer wants to tell Claude's server to hold each conversation for the whole afternoon and looks for a setting.

Message threads, the Messages API beta (header `message-threads-2026-08-12`) that keeps a conversation server-side, have no such setting. The API chooses how long to keep a thread each time it stores a response, and developers can't change that. Threads are best-effort and short-lived:

- The figure to plan around is 5 minutes after the last response the API stored.
- The API might pick a longer time, never more than 1 hour, and it may differ between responses.
- A thread might also end before 5 minutes have passed.

For this app, long pauses will often mean resending the full conversation in a new create request.